Anyone looking for working models of Claude Code plugin skills can study six skills in Anthropic's plugin-dev toolkit. For good organization, see plugin-structure; for clear critical concepts, command-development; for real-world examples, plugin-settings. Comprehensive references appear in mcp-integration, AI-assisted creation and references in agent-development, and progressive disclosure and utilities in hook-development. This study list comes from the toolkit's skill-development skill.